**`CLAUDE_CODE_ENHANCED_TELEMETRY_BETA`**

`CLAUDE_CODE_ENHANCED_TELEMETRY_BETA=1` enables span tracing, the beta OpenTelemetry traces feature of Claude Code. The name `ENABLE_ENHANCED_TELEMETRY_BETA` is accepted as well. The variable isn't enough alone: `CLAUDE_CODE_ENABLE_TELEMETRY=1` must also be set, and `OTEL_TRACES_EXPORTER` then chooses where the spans are sent. That exporter variable takes a comma-separated list of types, such as `console` and `otlp`, and the value `none` disables it.

```bash
export CLAUDE_CODE_ENABLE_TELEMETRY=1
export CLAUDE_CODE_ENHANCED_TELEMETRY_BETA=1
export OTEL_TRACES_EXPORTER=otlp
claude
```